**Provider-specific audience identifiers and MCP servers**

A provider-specific audience identifier is a value that some authorization server products always place in a token's audience (the JWT `aud` claim) instead of the client's `resource` value. With such a product, a Model Context Protocol (MCP) server should compare the audience with that identifier. It keeps its own URL as the `resource` in its Protected Resource Metadata (PRM) document. The identifier must belong to this MCP server only, so don't share one application registration between servers.